Marta, an Owner of her company's Team organization, wanted to freeze spending for the month, so she switched off usage credits in **Organization settings > Usage**. A week later, automated comments are still appearing on GitHub pull requests and charges are still arriving.

This is how Claude Ship behaves on Team and Enterprise plans. Its agents (Code Review, and the public beta PR Steward and Claude Approvals) bill through usage credits, but turning those credits off doesn't stop them. An agent that is on keeps running and keeps billing the organization. To end the charges, Marta has to turn off the agents themselves: Claude Approvals first, then PR Steward, then Code Review. Approvals must go before Code Review because an approval policy can start billed reviews where Code Review is off.